A developer on a Windows laptop is building a flashcard generator for language learners. He set up Anthropic's `ant` CLI, the terminal tool for the Claude API, in his Linux environment on Windows and signed in there. When he launches his program from the Windows side, it doesn't pick up that sign-in.

His installation route is a supported one. On Windows, `ant` can be installed inside Windows Subsystem for Linux (WSL) with the curl command:

```bash
curl -fsSL https://platform.claude.com/install/ant.sh | sh
ant auth login
```

The mismatch lies in where the code runs. `ant auth login` stores credentials locally, and a developer who signs in with the CLI inside WSL should run their code inside WSL too, so that the code finds the sign-in. The fix is to start the flashcard program from the WSL shell.